**Found large build-to-build variation in my generated artifact. Plan: triple the reps. Good?**

No. Reps are repeated eval runs, and extra reps over one build only rescore the same artifact, so they can't see how much builds differ. When the prompt you tune in a Claude-powered app generates something that the eval then scores (a memory store, retrieval index or synthesized corpus), and the spread between no-change builds is larger than a plausible effect of one edit, you have two real options. The first is to build K times for each variant and compare means pooled across those builds. The second is to move the lever closer to the score, so that the stochastic build step no longer separates what you edit from what gets measured.